Two teammates at a solar installer are reviewing each other's code. Ines has a single-turn workflow, while Kofi has an agent loop that sends many requests as Claude's script works through panel readings. They disagree about whether both must carry an identifier from one response into the next request.

Both use Programmatic Tool Calling (PTC) on the Claude API's beta messages API, where Claude writes code that calls tools inside a code execution container. Passing the container ID back is necessary only for stateful workflows such as Kofi's loop, and single-turn workflows do not require it. The Claude Cookbook tutorial of November 24, 2025 handles it in Python by saving `response.container.id` as `container_id` and adding this argument to `client.beta.messages.create`:

```python
extra_body={"container": container_id} if container_id else None
```

Ines can leave it out, and Kofi keeps it.